**How do I authenticate this telemetry workspace listing on Google Cloud?**

*We run Claude through Google Cloud, the Anthropic managed setup. I'd like to check which workspaces a telemetry destination has, but I'm not sure about the host or what token to send.*

On Google Cloud (Anthropic managed), call the List Telemetry Destination Workspaces endpoint, a beta organization endpoint, at `claude.googleapis.com`, and authenticate with a gcloud application-default access token:

```bash
curl https://claude.googleapis.com/v1/projects/$ANTHROPIC_GOOGLE_CLOUD_PROJECT/locations/global/claudeOrganization/invoke/v1/organizations/telemetry_destinations/$DESTINATION_ID/workspaces \
    -H 'anthropic-version: 2026-10-21' \
    -H "Authorization: Bearer $(gcloud auth application-default print-access-token)"
```

The URL contains your project, the `global` location and `claudeOrganization/invoke`, followed by the endpoint's usual path. The `gcloud auth application-default print-access-token` command produces the token that is sent as the bearer value. Set `DESTINATION_ID` to the destination's ID, which has the form `tdst_...`.